A graduate student querying her citation graph always grabbed the first item of the reply and assumed it was the written answer. She wants code that finds the answer wherever it sits and fails with a useful message when there is none.

The Claude Cookbook knowledge graph guide reads a Messages API response by type rather than by position. After calling `client.messages.create` with `claude-sonnet-5-5` in the Python `anthropic` SDK, it searches `response.content` for the first block whose `type` is `"text"`:

```python
text_block = next((b for b in response.content if b.type == "text"), None)
if text_block is None:
    raise ValueError(f"No text block in response (stop_reason={response.stop_reason})")
return text_block.text
```

When a text block exists, its `text` is returned. When none does, the `ValueError` reports `response.stop_reason`, which gives her something concrete to look at in the traceback.